# Design note: tools that a delegated worker gains or loses in Claude Code

**Context.** We are planning a Claude Code setup on Linux in which workers search code, plan changes and delegate further. A subagent normally inherits the main conversation's tools, narrowed by filters, but several tools depend on conditions that the `tools` field can't override.

**Searching.** Our main conversation may not have Glob and Grep. That doesn't rule them out for a search subagent, since Linux is one of the platforms, along with macOS and WSL, where a subagent can receive both tools anyway.

**Planning.** A subagent keeps `ExitPlanMode` only when its `permissionMode` is `plan`. Under any other mode the tool is removed, even if `tools` lists it, and foreground or background execution makes no difference. Our planning subagent therefore sets `permissionMode` to `plan`.

**Nested delegation.** Subagents spawn other subagents with the `Agent` tool. At the depth limit, Claude Code removes `Agent` from the subagent, again in both foreground and background. A fork, which receives its parent conversation's exact tool pool, behaves differently there: `Agent` remains in its list, but calling it returns an error instead of spawning. Workers at the deepest level must finish their work themselves.

**Task tracking and cron.** Teammates in agent teams keep two extra groups of tools. `TaskCreate`, `TaskGet`, `TaskList` and `TaskUpdate` are the task tools, and `CronCreate`, `CronDelete` and `CronList` are the cron tools. None of these seven is among the built-in tools that background subagents are listed as keeping, so we consider teammates for work that needs them.